# Briefing: The Checklist Behind a Clinic Practice-Area Guide

**Subject:** the checklist used by build-guide (`/legal-clinic:build-guide`), the skill in the legal-clinic plugin of Anthropic's claude-for-legal repository that helps a supervising attorney configure the plugin's student-facing skills for one practice area.

**What it asks.** The checklist has six items, which the supervisor can skip through or treat as the table of contents for the interview:

- What a student needs to know before touching a case, including ethics rules, confidentiality and the student's scope of authority.
- The 3–5 most common mistakes students make in the practice area, and how the skill should catch them.
- When the student must stop and get the supervisor's sign-off.
- The reading level for client communications.
- The local rules, forms or deadlines every student should know.
- When the skill should teach and when it should do the work, with a default that can be overridden per document type.

**Sign-off points.** Four examples accompany the sign-off item: filing, sending to a client, making a representation, and advising on strategy.

**Reading level.** According to the skill, 6th grade is the usual target for client communications in legal aid.

**When it is used.** The skill instructs Claude to go through the checklist at the start of the interview. That preview lets the supervisor know what is coming and flag which items they already hold strong views on and which they want to think through.

**Skipped items.** If the supervisor waves an item off, Claude is told to skip it and record it in the guide as "not specified — skill uses defaults."